To let Claude call one of your own functions through the Claude API, you tell it what the function is called, what it does and which arguments it accepts. Those three pieces go in the tool definition's `name`, `description` and `input_schema` fields, and each tool needs all of them. The arguments are written as JSON Schema.

```json
{
  "name": "get_weather",
  "description": "Get current weather for a location",
  "input_schema": {
    "type": "object",
    "properties": {
      "location": {"type": "string", "description": "City and state, e.g., San Francisco, CA"},
      "unit": {"type": "string", "enum": ["celsius", "fahrenheit"], "description": "Temperature unit"}
    },
    "required": ["location"]
  }
}
```